**Q: A colleague told me reranking is where the real gains are, and that adding context to chunks barely moves anything. True?**

The Claude Cookbook guide "Enhancing RAG with contextual retrieval" (September 13, 2024) found otherwise on its dataset of 9 codebases. Contextual embeddings, which add relevant context to each chunk before it is embedded, produced the largest single improvement, put at about 5-7 percentage points. Pass@k measures whether the correct chunk is in the first k results:

| Approach | Pass@5 | Pass@10 | Pass@20 |
|---|---|---|---|
| Baseline RAG | 80.92% | 87.15% | 90.06% |
| Contextual embeddings | 88.12% | 92.34% | 94.29% |

Reranking did reach the highest absolute score, 95.26% Pass@10, but it was layered on contextual embeddings and added roughly 3 points to their 92.34%.